`ANTHROPIC_AWS_API_KEY` holds an API key generated in the AWS Console, which the `ant` CLI can use on Claude Platform on AWS in place of AWS credentials. The same key can be piped to the `--aws-api-key-stdin` flag instead of being set as a variable. Such a key is valid only in the region where it was generated, so the region given to `ant` through `--aws-region` or `AWS_REGION` has to be that same region.